Claude in Amazon Bedrock is the offering that serves Claude through the Messages API on Amazon Bedrock's `bedrock-mantle` endpoint. Requests go to the path `/anthropic/v1/messages`. The Messages API shape is the one developers already use with Anthropic's Claude API, so the request format carries over. What comes from AWS is the layer around the call: authentication, billing and security boundaries are all AWS-native.